**Q: What file type and size does the Claude Tag plugin upload take? I remember 512 MiB from somewhere.**

That number belongs to a different path. The 512 MiB cap applies to the archive of a GitHub repository that is synced as a plugin marketplace. A plugin that you upload for Claude Tag through organization settings must be a `.zip` or `.plugin` archive of up to 200 MB.

File type and size aren't the only requirements. The archive has to be a Claude Code plugin, meaning a package of one or more skills in a layout that format accepts, such as a `.claude-plugin/plugin.json` manifest at the root with each skill at `skills/<name>/SKILL.md`.